**I thought running the approval flow again always gave fresh tokens. Can't I do that for a customer linked with `billing:attribution offline_access`?**

No, that scope pair is the exception. In Linked billing (Claude Platform, beta), suppose a user profile's connection to a customer's Claude organization has `billing:attribution offline_access` and the customer approves the same two scopes a second time. The code exchange returns `invalid_grant`. It issues no tokens, and the existing connection remains exactly as it was.

New OAuth tokens for such a connection take two steps: unlink the customer, then have them link again. The behavior you remember belongs to connections with `billing:attribution` alone, where a repeat approval returns the same connection ID and a new access token.